**Decision guide: choosing the `match` block of a Kubernetes federation rule**

In Workload Identity Federation (WIF) for the Claude API, a federation rule decides which Kubernetes tokens may be exchanged for an Anthropic token. Its `match` block tests the token's `sub` claim, which has the form `system:serviceaccount:<namespace>:<service-account>`, and its audience. The goal is the narrowest scope that still fits the workload.

| Situation | Choice |
|---|---|
| One service account needs access | Put the complete `system:serviceaccount:<namespace>:<name>` value in `subject_prefix` and leave off the trailing `*`. |
| All service accounts in one namespace should map to the same Anthropic service account | `system:serviceaccount:inference:*` is acceptable for the `inference` namespace, and only under that condition. |
| A second namespace needs access | Create another rule and another Anthropic service account for it. Leave the first rule as narrow as it was. |
| A cluster-wide wildcard looks convenient | Avoid `system:serviceaccount:*`. It covers every service account in the cluster, so any pod can obtain a federated Anthropic token. |

The trailing `*` turns the value into a prefix match, and the full value without it pins both namespace and name:

```json
"match": {
  "subject_prefix": "system:serviceaccount:inference:inference-worker",
  "audience": "https://api.anthropic.com"
}
```

The `audience` field belongs in every row of the table. When it is missing, the rule also accepts the cluster's default-audience tokens, and every pod already has one projected. Require `audience` on the rule and give the pod's `serviceAccountToken` projection an identical value, so that Anthropic rejects the default-audience tokens.